A craft brewery's software suite has several small assistants, for recipe scaling, tank scheduling and label copy, each on a different model. All of them ask `claude-mythos-5-1` for strategy. The developer now plans two additions, one running on `claude-fable-5-1` and one on `claude-fable-5-2`.

In the Claude API advisor tool (beta), the executor is the request's `model` and the advisor is the `model` inside the tool definition. `claude-mythos-5-1` and `claude-fable-5-1` can advise every supported executor except `claude-fable-5-2` and `claude-mythos-5-2`.

The `claude-fable-5-1` assistant can therefore keep the shared advisor. As executors, `claude-fable-5-1` and `claude-mythos-5-1` take only four: `claude-mythos-5-2`, `claude-fable-5-2`, `claude-mythos-5-1` and `claude-fable-5-1`. The `claude-fable-5-2` assistant would get a 400 with the shared setting, so its tool definition needs `claude-mythos-5-2` or `claude-fable-5-2` in the `model` field.